"Claude for the legal industry," a guide by Anthropic, argues that AI has matured "from a curiosity into a practical tool." According to the guide, that tool can help with three pressures on legal work: matters that are more complex, clients who expect faster turnaround, and hiring that is harder than it once was. The guide also predicts that firms and legal departments that adopt AI thoughtfully now will be better positioned for what comes next.